**Changing a telemetry destination's workspaces on Claude Platform on AWS**

*I'd like a teammate to view which workspaces are attached to a telemetry destination and add or drop one. Which permissions is that?*

Three IAM actions with the `aws-external-anthropic` prefix handle this on Claude Platform on AWS. Viewing the list with `GET /v1/organizations/telemetry_destinations/{id}/workspaces` requires `ListAccountTelemetryDestinationWorkspaces`, which is account-scoped and needs `Resource: "*"`.

On `/v1/organizations/telemetry_destinations/{id}/workspaces/{workspace_id}`, `POST` requires `AddTelemetryDestinationWorkspace` and `DELETE` requires `RemoveTelemetryDestinationWorkspace`. These two apply to the workspace in the route, and only on a destination whose **Workspaces** option is **Selected**. Changing an **All except** list takes `UpdateAccountTelemetryDestination` instead. A policy that denies `Create*`, `Update*` or `Delete*` still allows adding and removing workspaces.